`allowAgentAnnotation` and `allowCustomerAnnotation` are the two Zoom Cobrowse SDK settings that turn on drawing over the shared screen. Setting the first to `true` lets the agent draw, and setting the second to `true` lets the customer draw. The zoom-cobrowse-sdk skill in the partner-built Zoom plugin (anthropics/knowledge-work-plugins) shows both enabled together.

```javascript
const settings = {
  allowAgentAnnotation: true,      // Agent can draw
  allowCustomerAnnotation: true    // Customer can draw
};
```